**Workspace ID support in AWS SDK package 0.7.0 (TypeScript)**

Version 0.7.0 of the AWS SDK package in Anthropic's TypeScript SDK repository (`packages/aws-sdk` in `anthropic-sdk-typescript`) was released on 2026-09-04. It contained one API feature: support for sending a workspace ID, the identifier of a workspace, on more endpoints. The change widened the set of endpoints on which the ID could be sent.